Claude Code telemetry is outside customer-managed encryption key (CMEK) coverage in one connection setup: when Claude Code goes through an LLM gateway or proxy, meaning a custom `ANTHROPIC_BASE_URL`. In that case CMEK on Claude Platform doesn't apply to Claude Code's operational telemetry. Setting the `DISABLE_TELEMETRY` environment variable to `1` turns the telemetry off:

```bash
export DISABLE_TELEMETRY=1
```